Sofia's parser crashes when it loads a message from Anthropic, because she assumed every value was a flat string. She maintains internal tools for a travel agency and needs the real shapes.

The message is a review notice, read with Get Review Notice (`GET /v1/compliance/review/notices/{notice_id}`), a beta Compliance endpoint of the Claude API that an Admin API key with the `read:compliance_review_cases` scope can call. Its example 200 response looks like this:

```json
{
  "id": "id",
  "case_ids": [
    "string"
  ],
  "created_at": "2019-12-27T18:11:19.117Z",
  "kind": {
    "type": "response_requested"
  },
  "message": "message",
  "organization_id": "organization_id",
  "respond_by": "2019-12-27T18:11:19.117Z",
  "type": "compliance_review_notice"
}
```

Here the top-level `type` is `"compliance_review_notice"`, and `case_ids` is an array of strings. The `kind` field is an object with its own `type`, shown as `"response_requested"`. Both `created_at` and `respond_by` are timestamps. Sofia updates her parser to loop over `case_ids` and to read the `type` inside `kind`.